# Code review: cron expressions for Claude Code's `CronCreate` tool

A teammate proposed four schedules for session-scoped tasks in Claude Code. `CronCreate`, the tool Claude uses to schedule such a task, takes five fields: `minute hour day-of-month month day-of-week`.

```text
1.  0 9 * * MON-FRI   recurring: weekday standup summary
2.  0 9 L * *         recurring: last day of the month
3.  0 9 1 * 1         recurring: the 1st, only when it is a Monday
4.  30 14 15 3 *      fire once: release reminder, must not be early
```

**Line 1.** Name aliases such as `MON` and `JAN` aren't supported. Day-of-week is numeric, from `0` or `7` for Sunday through `6` for Saturday. Weekdays at 9am local are written `0 9 * * 1-5`.

**Line 2.** `L` is extended syntax, which `CronCreate` doesn't support, along with `W` and `?`. Every field is limited to wildcards (`*`), single values (`5`), steps (`*/15`), ranges (`1-5`) and comma-separated lists (`1,15,30`).

**Line 3.** This is valid but means something else. Under standard vixie-cron semantics, which Claude Code follows, a date matches if either day-of-month or day-of-week matches when both are constrained. The task would run on every 1st and on every Monday.

**Line 4.** The expression correctly reads March 15 at 2:30pm local. However, a one-shot task on `:00` or `:30` can run up to 90 seconds early. Move it to any other minute; `3 9 * * *` shows the pattern for a 9am task.

Known-good forms to copy from:

```text
*/5 * * * *    every 5 minutes
0 * * * *      every hour on the hour
7 * * * *      every hour at 7 minutes past
0 9 * * *      every day at 9am local
```